**Q: If Claude asks me a question in Claude Desktop and I close the session without replying, does it just carry on without me? It did once, on our third-party provider setup.**

That was the earlier behavior. Claude Code 2.1.328 (November 19, 2026) changed it so that a session closed with a question open ends the turn instead of continuing without an answer.

The change covered Claude Desktop sessions and Agent SDK sessions under any of these conditions: the session is on a third-party provider, telemetry is off, or feature flags are off. Your third-party provider setup meets the first condition, so on 2.1.328 or later closing with an unanswered question ends the turn.